A logistics company has a backend written partly in Go and partly in a language that few outside libraries support. Marek, its lead engineer, wants both parts to send shipment notes to Claude for summaries, and he wonders whether he must rewrite anything in Python first.

He doesn't. A server can contact the Anthropic API in two ways: through an official SDK (a software library from Anthropic) or with plain HTTP requests. Anthropic provides SDKs for Python, TypeScript, JavaScript, Go and Ruby.

Marek's Go service can use the official Go SDK, and the other service can make plain HTTP requests to the API. With either route, the call comes from the server rather than client-side code, and each request includes the API key, the model name, the messages and a max tokens limit.